A real-estate firm runs a listing writer and a tenant chatbot on the same Claude model, each with its own API key. The usage breakdown by model shows one large total, and the developer can't tell which product drives it.

Model is only one way to slice the report. In the Usage and Cost Analytics API, `GET /v1/organizations/analytics/usage` accepts other `group_by[]` dimensions, including `api_key_id`, `workspace_id`, `service_tier` and `context_window`. Since the two products have separate keys, `group_by[]=api_key_id` splits their token counts. Had they been divided by workspace, `workspace_id` would do that job, and `service_tier` shows how much traffic runs on the batch tier.

One limit applies: a Claude Enterprise organization can't split its reports by API key, workspace or service tier.